Claude Sonnet is supported for Claude Managed Agents dreams in four versions: Claude Sonnet 5.6, 5.5, 5 and 4.6. Claude Haiku appears in a single version, Claude Haiku 5.5, and no other Haiku model is on the list. A dream is an asynchronous job that reads a memory store and earlier session transcripts and outputs a reorganized store. This support applies to the research preview on the Claude API, which also covers several Opus and Fable models.